`onUserJoin`, `onUserLeave`, `onUserVideoStatusChanged` and `onUserAudioStatusChanged` are the user event callbacks that `BotDelegate` overrides in the Zoom plugin's Linux example for the Zoom Video SDK. All four receive a `userList` as their second parameter. The first parameter differs: the join and leave callbacks get a user helper, the video callback a video helper, and the audio callback an audio helper.

```cpp
virtual void onUserJoin(IZoomVideoSDKUserHelper* pUserHelper,
                       IVideoSDKVector<IZoomVideoSDKUser*>* userList) override;
virtual void onUserLeave(IZoomVideoSDKUserHelper* pUserHelper,
                        IVideoSDKVector<IZoomVideoSDKUser*>* userList) override;
virtual void onUserVideoStatusChanged(IZoomVideoSDKVideoHelper* pVideoHelper,
                                     IVideoSDKVector<IZoomVideoSDKUser*>* userList) override;
virtual void onUserAudioStatusChanged(IZoomVideoSDKAudioHelper* pAudioHelper,
                                     IVideoSDKVector<IZoomVideoSDKUser*>* userList) override;
```